The Evernote MCP server, which connects an Evernote account to AI tools, includes features for keeping that account organized. The Evernote plugin's Claude marketplace listing says it can move notes between notebooks and add or remove tags. It can rename tags and re-parent them, meaning place them under a different parent tag. It can also create notebooks and Spaces as the user's work grows.